A reader catching up on a Slack channel is meant to receive an overview of the main topics, the key decisions or action items that were mentioned, notable announcements or updates, and the active threads along with their conclusions where there are any. The summary holding these four things is to be concise and arranged by topic or theme. These requirements come from step 4 of the `summarize-channel` command in the partner-built Slack plugin, in the anthropics/knowledge-work-plugins repository.